Two exports landing in the same folder may carry different offsets, one `-04:00` and the other `+00:00`, and a merged row would hide exactly that mismatch. The Claude for Manufacturing plugin therefore gives every data source a separate row in its config profile, including those not yet asked about, which read "not checked". An observed skew such as `+1h vs NetSuite` remains visible: the profile treats it as a finding, not as something to correct away. These rules govern the table headed `### Source clocks`.